**Write access to gating records (Python)**

Gating records tell a Claude API application whether a risky tool call has its approval or passed check. They must be filled from the approver or the checking system itself. Nothing that Claude sends, and no text that a tool passes on, may add to them. In an agent with async tools, whose results can arrive long after their calls, a refund tool named `issue_refund` consults such a store:

```python
# Your approval system fills this store. Nothing in the conversation can write to it.
approved_refunds: set[str] = set()
```